**The 1000-entry cap on Claude Tag repository lists**

At most 1000 entries fit in a repository list when an update adds an entry to it. A Claude Tag Bundle is also limited in how many GitHub accounts it holds access in, and in how many repositories it can access within one account. For a whole GitHub organization, an entry of the form `owner/*` in `repositories` grants access. Requests over these limits fail with status `400` on the Claude Tag API, a beta restricted to Claude Enterprise organizations, and need a list that fits. Both cases share the error code `repository_limit_exceeded`.